**Q: I have my `IZoomVideoSDK` pointer working on Linux. How do I get at things like chat, recording or live captions from there?**

Each of those features has a helper, a feature-specific object that you retrieve from the main Zoom Video SDK object with a getter method. The Video SDK Linux guide in the Zoom plugin for Claude shows seven of them, covering audio, video, screen sharing, chat, recording, live streaming and live transcription:

```cpp
IZoomVideoSDKAudioHelper* audio = video_sdk_obj->getAudioHelper();
IZoomVideoSDKVideoHelper* video = video_sdk_obj->getVideoHelper();
IZoomVideoSDKShareHelper* share = video_sdk_obj->getShareHelper();
IZoomVideoSDKChatHelper* chat = video_sdk_obj->getChatHelper();
IZoomVideoSDKRecordingHelper* rec = video_sdk_obj->getRecordingHelper();
IZoomVideoSDKLiveStreamHelper* stream = video_sdk_obj->getLiveStreamHelper();
IZoomVideoSDKLiveTranscriptionHelper* transcription = video_sdk_obj->getLiveTranscriptionHelper();
```

Every getter returns a pointer to the matching helper interface. For spoken text, look at `getLiveTranscriptionHelper()`, which returns an `IZoomVideoSDKLiveTranscriptionHelper*`.